**Q: We're adding the full network test from Zoom's Probe SDK. Is there any input we should sort out ahead of time?**

One item is called out for that case. For comprehensive network diagnostics, the Probe SDK preflight runbook in the partner-built Zoom plugin (in Anthropic's knowledge-work-plugins repository) says to verify your strategy for the optional JS/WASM URL override. The runbook lists this under confirming required inputs, although the override itself is optional.

The two URLs show up as the first arguments in the call signature that the runbook gives:

```
startToDiagnose(jsUrl, wasmUrl, config, statsListener)
```

The runbook also cautions that API and option naming can drift by version, so check these names against the current Probe SDK reference.